Silence from an agent can mean several things. A developer whose agent assembles menus and shopping lists for a catering business can't tell whether it is busy, finished for now, or blocked on her, and she has been adding her own timing logs to find out.

Attaching with `ant beta:sessions connect` (`ant` CLI 1.32.0 or later) answers this directly. The terminal view shows the Claude Managed Agents session's messages and tool calls live, and each call comes with its duration and outcome, so a slow or failed call is visible. A status bar reports whether the session is running, idle, or waiting for her approval.

```bash
ant beta:sessions connect sesn_011CZkZAtmR3yMPDzynEDxu7
```

One case limits what she can do. If the session is `terminated` or deleted, the view is read-only, so she can look at it but not steer the agent.